On a freight broker's dashboard, shippers choose cargo type and route from menus, and Claude picks a matching service tier. The same company also gives larger shippers a programmatic endpoint, built earlier by another team, which accepts any text and hands back Claude's full reply. The dashboard developer considers the product locked down.

A non-promptable offering on Claude Platform needs limits that the product enforces, and one guardrail for keeping them working is to check for workarounds. A workaround is another way to reach Claude that skips the limit. If a web app has a limit but the product's API doesn't, the offering might still be promptable.

The broker's team should list each route by which shippers can reach Claude and confirm that the limit applies on every one, including the endpoint.